**When a company both builds and deploys AI**

A company that builds AI products for enterprise customers and one that deploys off-the-shelf AI tools internally need different treatment from an AI governance assistant, and some companies do both. For those, an answer of "both" is not enough during setup: Claude is directed to work out whether building or deploying carries the larger governance obligation at present. Skipping the question altogether is ruled out, since the answer changes how the plugin's skills operate. This instruction belongs to `cold-start-interview`, the onboarding skill of the `ai-governance-legal` plugin in Anthropic's claude-for-legal repository on GitHub.